**Troubleshooting smart reports: hidden names, missing drilldowns and spend limits**

These entries cover smart reports, the Claude Enterprise feature that analyzes how a team uses Claude.

**Every session shows "User" and there are no session IDs.**
Check the "Allow attribution to individual users" toggle in the Analytics section of **Organization settings > Capabilities**. It is optional and off by default. While it stays off, all drilldowns (the session lists behind a chart) replace names with "User" and hide session IDs. An Owner or Primary Owner can turn it on.

**The toggle is on, and sessions still say "User."**
This is expected. Drilldowns stay anonymous by default even when attribution is allowed. The person viewing the report gets a control inside the report that reveals member names and session IDs, and every reveal is logged.

**The Inefficiencies section doesn't open into sessions.**
Nothing is broken. Inefficiencies counts sessions that produced nothing usable and sessions that were personal or off-topic, along with their cost. It presents only the aggregate count and cost, without summaries or a drilldown.

**The report says someone is held back by a spend limit, but I can't raise it.**
The Recommendations section identifies people whose work is being held back by their spend limit. Raising that limit from the report takes two things together: billing permission, and the report's attributed view. If either is missing, the change can't be made from the report. For people a report is shared with, its creator has an optional "Allow attributed view for people you share with" toggle, available only when the organization-level attribution toggle is on.

Smart reports should not be used for evaluating individual performance or making employment decisions.